`review-responses/` is the folder of a Claude Enterprise Frontier Safeguards (EFS) Amazon S3 bucket where you write your review responses. Users who write there need `s3:PutObject` on `review-responses/*`, together with `kms:GenerateDataKey` and `kms:Decrypt` on the KMS key that encrypts the bucket. Write each response with the bucket's default encryption. A response encrypted under a different KMS key is one that Anthropic cannot read.